A report generator for a logistics firm produces very long answers from a shared data brief. The next request goes out two minutes after the previous answer finishes, yet the brief is processed from scratch.

The explanation lies in how prompt caching on the Claude API counts time. An entry's lifetime runs from the start of the request that writes or reads it, and the end of the response plays no part. Generation time uses up the lifetime, so the window for a follow-up equals the lifetime minus generation time. If a report takes 4 minutes under the default 5-minute lifetime, about 1 minute is left, and a request two minutes later may find the entry gone.

When responses are long and the next request might start after the lifetime elapses, the fix is the 1-hour cache TTL (time to live).